`effort` has three distinct effects on the Claude API prompt cache, depending on how it is set. Sent explicitly at the model's default value, it is the same as omitting it and breaks nothing. Changed at the top level between requests, it should be treated as starting the cache over. Changed per message, it keeps the cache only where both the model and the `thinking` setting in the request accept per-message effort; any other combination returns a 400.